# Lecture Notes: Why Session Status and Run Status Diverge

A Claude Managed Agents session (beta on the Claude API, Claude Platform on AWS, and Claude Models on Google Cloud, Anthropic managed) reports `running` or `idle`. A workflow run, the background execution of a program that the agent wrote to coordinate other agents in separate threads, has a life of its own. Four mismatches follow.

**Running with nobody working.** While a run is running, expect the session to read `running`, including stretches when no thread of the run is active.

**Running with somebody waiting.** The session moves to `idle` with `requires_action` when a thread waits on your client and no thread is working. If other threads are busy, a thread can be waiting on you while the status still says `running`. A client should therefore respond to each `agent.custom_tool_use` event, the request to run one of your own tools, as soon as it appears instead of waiting for an idle.

**Idle with a run still open.** A paused run does not keep the session `running`. At the budget, for instance, the session goes idle with `budget_reached` while the run remains open, and the work is incomplete until that run ends. The stop reason `retries_exhausted` can produce a similar picture. It means that the agent's turn failed on an error, either because retries ran out or because the error can't be retried, as with a billing failure. A run might still be running when this idle arrives.

**Idle that ends without you.** Suppose a `retries_exhausted` idle has arrived, and a run has ended whose result the agent has not read. The server starts a new turn with no input from your client, and the session returns to `running`. The right response is to wait for the next idle. A loop that exits on `retries_exhausted` stops even when that turn is about to begin.